`chat_cowork_unified_metrics.sessions` in List User Activity (`GET /v1/organizations/analytics/users`, Claude Enterprise, `read:analytics` scope) describes Cowork sessions under Chat and Cowork unified, meaning Cowork's features inside claude.ai chat. Its fields fall into two types.

Always a number: `action_count`, `artifacts_created_count`, `connectors_used_count`, `dispatch_turn_count`, `message_count`, `skills_used_count`.

Number or null: `plugins_used_count`, `distinct_connectors_used_count`, `distinct_plugins_used_count`, `distinct_session_count`, `distinct_skills_used_count`, `edit_tool_count`, `file_edit_count`, `multi_edit_tool_count`, `notebook_edit_tool_count`, `write_tool_count`, `sessions_with_file_edits_count`.